**Explicit prompting for subagents**

Explicit prompting means mentioning a subagent by name in the prompt. In the Claude Agent SDK, it is one of the fixes for cases where Claude completes a task directly instead of delegating to a subagent you defined, such as a `code-reviewer` agent. A subagent is a separate agent instance for a focused subtask. The Python call below names it in the prompt.

```python
async for message in query(
    prompt="Use the code-reviewer agent to check the authentication module",
    options=ClaudeAgentOptions(
        allowed_tools=["Read", "Grep", "Glob", "Agent"],
        agents={
            "code-reviewer": AgentDefinition(
                description="Reviews code for problems",
                prompt="You are a code reviewer.",
                tools=["Read", "Grep", "Glob"],
            )
        },
    ),
):
    if hasattr(message, "result"):
        print(message.result)
```